A podcast app uses Claude Opus 5 to turn episode titles into short captions. The developer has been writing "just answer, don't deliberate" in the prompt and would prefer a request setting that does this.

On models that allow it, the Claude API can disable thinking, which is Claude's internal reasoning before the answer. In the Anthropic Go SDK, fill the `Thinking` field of `anthropic.MessageNewParams` with the union's `OfDisabled` variant, a pointer to an empty struct:

```go
Thinking: anthropic.ThinkingConfigParamUnion{OfDisabled: &anthropic.ThinkingConfigDisabledParam{}},
```

Acceptance depends on the model and on effort, the cost-quality setting. Claude Opus 5 takes it at effort `high` or lower, which covers its default of `high`, and returns a 400 at `xhigh` or `max`. Claude Opus 5.6, Claude Sonnet 5.6 and Claude Opus 5.5 return a 400 at every effort, so there the app would lower `Effort` under `OutputConfig`.